To enforce its rule that account holders be 18 or older, Claude draws on age information passed along by app stores such as the App Store and Play Store. That information reaches app developers because new laws in certain US states oblige app stores to check users' ages and share the result. In the Claude mobile app, this app-store age verification is what lies behind the minimum age requirement access restriction.